**Locating credentials for the Zoom Cobrowse SDK**

A developer filling in a `.env` file for the Zoom Cobrowse SDK needs to know where the credential values come from. The Zoom plugin for Claude, kept at `partner-built/zoom-plugin` in `anthropics/knowledge-work-plugins`, answers this in its Cobrowse SDK environment variables reference: look in the Zoom Marketplace, under App Credentials for the Cobrowse/Contact Center SDK app. That one location supplies both of the required values, namely `ZOOM_SDK_KEY`, which serves as the SDK identity, and `ZOOM_SDK_SECRET`, which signs SDK auth.